**I figured that if a fallback model can't take over a message thread, the API would throw an error so I'd notice. True?**

False: it's silent. With server-side fallback on Claude API message threads (beta), the API has to rebuild the thread's conversation for a fallback model. When it can't, it skips that model and returns no error. It might, for example, skip Claude Sonnet 5.5 on a Claude Sonnet 5.6 thread, or Claude Opus 5.5 on a Claude Opus 5.6 thread.

If the model you requested refuses and no fallback model is left, the response you get is that refusal. To fall back to a model that was skipped, send the full conversation in a request without the `thread` parameter.